The Claude Console's **Usage** page (platform.claude.com/spending/api-usage) carries token charts, request charts and two further charts devoted to Claude API rate limits, one for input tokens and one for output tokens. The rate limit charts have four uses. They show how much headroom remains for growth, reveal when traffic might be reaching peak use, indicate which rate limits are worth requesting, and help a developer learn how to raise caching rates.